A ski resort's trip assistant has a TypeScript web front end and a back-office viewer written in another language. Both should show Claude Managed Agents replies as they are typed out, and the developer is about to hand-write the fragment-joining logic twice.

The TypeScript side can skip that work. For live previews, the `event_start` and `event_delta` events that carry text during generation, the Python, TypeScript and Go SDKs ship an accumulator helper that implements the accumulate-and-reconcile pattern.

If the viewer's SDK is none of those three, the pattern is applied manually to the generated event types. The viewer creates an entry at `event_start`, appends `delta.content.text` under `(event_id, delta.index)` for each `event_delta`, and replaces the preview with the buffered `agent.message` matched by `id`. It closes leftovers at `span.model_request_end`. Either way, each stream connection gets its own accumulator instance.